# Worked example: tracing one morning report's numbers in Claude for Manufacturing

Suppose a supervisor at a site with a floor layout on file asks for the morning report from the daily-production-report skill of the Claude for Manufacturing plugin, a reference implementation in anthropics/claude-plugins-official.

Before writing any prose, Claude follows Step 10 (Emit) and builds a figures block in code: each count, total, percentage and "N of M" is printed from a computation run in the session and listed with its filter. The skill describes the error this prevents as "Thirty of the 39 events" written beside a log that holds thirty-one. Nothing is retyped from memory, and the block, required on every run, goes into the structured data behind the report so the supervisor can check any number.

The headline figures then quote the block: good output against plan, total output beside good when they differ, OEE (overall equipment effectiveness) with its three components, downtime minutes, and scrap at standard cost, marked as an estimate. Any caveat is attached to the figure it concerns.

The floor view draws on the same block, using the `### Floor layout - <site>` section of the plant profile, and computes nothing new. If one machine's mapping is unconfirmed, it shows as a neutral outline with no figure. A machine with no data is grey rather than 0%, and one with data but no computable OEE is grey with *OEE N/A* and the reason.

Say the day also has a late job and a breakdown diagnosis. Both outputs that follow are drafts for a human. The reschedule proposal goes to the scheduler to accept or reject, and the diagnosis stays labelled advisory unless its contract says a technician confirmed it. Neither the move, any reserved capacity nor the root cause is shown as approved.